A data engineer is writing a nightly job that converts documents to text, and he needs to tell a success from a failure without reading logs by eye.

The doc-extract skill in Anthropic's Claude for Healthcare plugin gives him separate signals for the two cases. It is run like this:

```bash
bun <this skill dir>/scripts/extract.ts <input-file> [--content-type <mime>]
```

A successful run prints JSON to stdout with the fields `text`, `method` and `pages`:

```json
{ "text": "...", "method": "liteparse | pdftotext | rtf-to-text | passthrough", "pages": 12 }
```

The `pages` field appears when the text contains page markers. A failed run prints `{"error": "..."}` to stderr and exits with code 1. His job can therefore check the exit code, parse stdout when the run succeeded, and read the error message from stderr when it did not.